A platform engineer at a freight broker gets a ticket to move the company's PHP quoting service onto a different Amazon Bedrock client. He searches the installed Anthropic PHP SDK (anthropic-sdk-php), which is version 0.10.0, and finds the ordinary Bedrock client but not the one named in the ticket.

The missing piece is the Bedrock Mantle client. It was created in version 0.11.0 of the PHP SDK, released on 2026-04-07, the same day as 0.10.0, so his install is one release short. The ordinary Bedrock client is older and dates from 0.6.0 (2026-02-19). Two later releases also touched the Mantle client: 0.15.0 (2026-04-14) made it use an auth header, and 1.24.0 (2026-12-21) added `beta` to the Foundry and Bedrock Mantle clients. He upgrades to 0.11.0 at minimum.